**Kickoff events in Claude Managed Agents and what precedes them**

A kickoff is the event that sets a Claude Managed Agents session (one agent run) to work. It is either `user.define_outcome` with a rubric, the default when the job is one deliverable, or `user.message`, and a session uses one of them, never both. Whichever is chosen, runtime code sends it only after the session's event stream is open.

```text
1. sessions.create()
2. open the event stream
3. send user.define_outcome or user.message
```